**Design note: keeping a local record of Claude Tag Slack channels**

Our provisioning tool calls Set Up Slack Channel (`POST /v1/organizations/claude_tag/slack_channels`, beta, Claude API) and keeps a copy of each channel it sets up. This note records how the copy is filled and compared.

*What is saved.* A 200 response is an object of `type: "slack_channel"`. We save all of it: `id`, `created_at`, `updated_at`, `settings`, `sources` and `slack`, which has the `channel_id` and `workspace_id`. In `sources`, a setting that comes from the channel itself has the form `{"type": "slack_channel", "slack_channel_id": ...}`.

*Change detection.* `updated_at` moves on every change to a setting, and it can also move when something that no response holds changes. A later timestamp therefore tells us to read the channel again, and we report a change only after comparing `settings`. The timestamp cannot track Bundles, because attaching a Bundle to a channel or detaching one does not by itself move it.

*Slack Enterprise Grid.* A channel shared across a Grid has the same Slack channel identifier in every workspace that sees it, so we record `workspace_id` together with `channel_id`. When a source has `type: "slack_grid_channel"`, the value comes from this channel as it is set up under another workspace of the Grid. We display the identifiers in that source's `slack` field so an administrator can see which workspace is involved.

*Concurrent edits.* HTTP 409 with the code `slack_channel_set_up_settings_conflict` means our request set the channel up and something else then changed or removed it. None of our `settings` were stored, so the tool marks them as not applied and does not assume that the channel still exists.